**`content` and its sibling fields on a local session message**

`content` is the array of blocks in a message from the Compliance API local session messages endpoint (Claude Enterprise). Its sibling fields include `role` (`user` or `assistant`), `model` and `provenance`. The blocks have these fields:

| Block | Fields |
| --- | --- |
| `text` | `text`, `truncated` |
| `tool_use` | `id`, `name`, `input`, `truncated` |
| `tool_result` | `tool_use_id`, `name`, `is_error`, `content` (array of `text` entries), `truncated` |

A block of any other type is swapped for the placeholder `[<block type> content not shown]`.